The developer of a recipe site is tired of writing a separate style rule for every screen width just to change how many recipe cards appear in a row. He would like one line that adapts by itself.

According to Anthropic's article "Build responsive web layouts", for most card grids, CSS Grid with the following declaration provides the most flexible responsive behavior without media queries:

```css
display: grid;
grid-template-columns: repeat(auto-fit, minmax(300px, 1fr));
```

Media queries are the rules that override styles at chosen viewport widths, and this pattern needs none. The article's reasoning is that Grid suits two-dimensional layouts and lets items automatically fill available space with `auto-fit` and `minmax()`. The recommendation covers most card grids, not all: the article says Flexbox excels at one-dimensional layouts where cards should wrap naturally based on available width.